**How do I tell from a Managed Agents session whether the agent is allowed to spin up sub-threads?**

Look at the session object that Create Session (`POST /v1/sessions`, a beta endpoint of the Claude API) returns, under `agent.multiagent`. If that configuration has `type: "multiagent_20261001"`, it carries a `subagents` field, and that field answers your question. With `type: "enabled"` the agent can spawn session threads, and two more fields come along: `inline_agents`, covering unsaved agents defined at spawn time, and `predefined_agents`, the saved agents it can spawn. With `type: "disabled"` it cannot spawn session threads at all:

```json
"subagents": { "type": "disabled" }
```

Note that `agent.multiagent` is null when the agent is single-threaded, and it can also be the `coordinator` variant, so check the type first.